`server_tool_use` and `mcp_tool_use` blocks record calls that the Claude API handles on its side, and their status shows only through the presence of a result block. Once the call has run, a block such as `web_search_tool_result` carries the call's `id` in its `tool_use_id` field. If no such block exists for the call, it is still waiting, and nothing else in the Messages API response says so.